# How to run clearing, compaction and memory in one Claude API agent session

Long-running agents on the Claude API can use three context features together. Tool-result clearing drops old, re-fetchable tool results. Compaction replaces the conversation so far with a summary. The memory tool lets the agent write notes to storage outside the context window. The Claude Cookbook context engineering guide, published March 20, 2026, ran all three in a single Python session.

**1. Enable both betas.** The request passes two beta identifiers:

```python
betas=["context-management-2025-06-27", "compact-2026-01-12"]
```

**2. Put both edits in one array.** Clearing has the edit type `clear_tool_uses_20250919`, and compaction has the edit type `compact_20260112`. They sit side by side in the `"edits"` list of `context_management`:

```python
context_management={
    "edits": [
        {
            "type": "clear_tool_uses_20250919",
            "trigger": {"type": "input_tokens", "value": 200_000},
            "keep": {"type": "tool_uses", "value": 6},
            "clear_at_least": {"type": "input_tokens", "value": 30_000},
            "exclude_tools": ["memory"],
        },
        {
            "type": "compact_20260112",
            "trigger": {"type": "input_tokens", "value": 180_000},
        },
    ],
}
```

**3. Shield the memory tool.** The line `"exclude_tools": ["memory"]` belongs on the clearing edit whenever the agent also has the memory tool. It stops clearing from removing memory reads and writes. An agent configured without it could lose track of something it saved moments earlier.

**4. Replace the numbers.** The values 200,000, 180,000, 6 and 30,000 were chosen so that all three features would visibly activate in one demonstration. They are not a production recommendation. Keep the structure, then set thresholds that match how your own agent's context grows.